For a runner written in Python or another language to fit the Claude API skill's eval tooling, its files on disk must match what the JavaScript scaffold writes. The report builder silently ignores a directory called `v1-better-prompt` or `variant_a`, so only `baseline` and `v<N>` are valid variant names. The runner follows the skill's field reference under `shared/evals/report/` and emits scores, transcripts and errors as `results.jsonl`, `traces/<id>_rep<k>.json` and `errors.jsonl`.